The runner script is the part of a minimal Claude API cost eval that executes the test. One invocation covers one configuration: it sends the frozen inputs (a fixed set of real requests) through that configuration, stores every output together with its `response.usage`, and reports pass rate and cost per task. To sweep a setting such as effort, call the script in a loop, once for each configuration under comparison.